**Questions .NET developers ask in their first week with the Anthropic C# SDK**

*What is the general shape of a call to the Claude API?*

Two objects are involved. You fill in an instance of a `Params` class, hand it to the client method that matches it, and get back a C# object deserialized from the response. The Messages API shows the pattern: `client.Messages.Create` accepts a `MessageCreateParams` and gives back a `Task<Message>`.

*Is every response parsed into a class like `Message`?*

No. Some API responses, such as non-JSON data, shouldn't necessarily be parsed. The SDK calls these binary responses, and the methods that produce them return `HttpResponse`. Downloading a file is one such method:

```csharp
using System;
using Anthropic;
using Anthropic.Models.Files;

AnthropicClient client = new();

FileDownloadParams parameters = new() { FileID = "file_id" };

var response = await client.Files.Download(parameters);

Console.WriteLine(response);
```

The request half follows the usual pattern, with `FileDownloadParams` coming from the `Anthropic.Models.Files` namespace. Only the return type differs.

*Which setting turns on request logging?*

None does, because the SDK has no logging option. Logging is done with a middleware that you write: create it with `Handler.Create()`, then set it in `Handlers` at the time you create the client.

*Am I limited to what the typed classes describe?*

The types are designed to make the documented Claude API convenient to use. The SDK also supports working with parts of the API that are undocumented or that it does not yet support.